**Q: How does the corporate-legal plugin keep track of filing deadlines across a lot of entities?**

Anthropic's Corporate Counsel Plugin (`corporate-legal`, in the claude-for-legal repository) handles this in its Entity Management module with one command:

```
/corporate-legal:entity-compliance
```

The command maintains a compliance calendar tracker in YAML and supports five operations: init, report, update, audit and export. The tracker covers filing deadlines by entity and by state. The skill can also run a health audit, ingest CT Corp reports and export to CSV. In the plugin's mapping of roles to modules, Entity Management is among the modules listed for a general counsel at a private company.